**No SDK here, just curl. Which URLs show failed scheduled triggers?**

Two GET endpoints serve deployment runs, the per-trigger records of a Claude Managed Agents scheduled deployment. `GET /v1/deployment_runs?deployment_id=...&has_error=true` lists one deployment's failed runs, and `GET /v1/deployment_runs/{deployment_run_id}` fetches a single run by its `drun_` ID. The feature is in beta and no SDK is adding the header for you, so send `anthropic-beta: managed-agents-2026-04-01` yourself.

```bash
curl -fsSL "https://api.anthropic.com/v1/deployment_runs?deployment_id=depl_01xyz&has_error=true" \
  -H "x-api-key: $ANTHROPIC_API_KEY" \
  -H "anthropic-version: 2026-10-21" \
  -H "anthropic-beta: managed-agents-2026-04-01"

curl -fsSL "https://api.anthropic.com/v1/deployment_runs/drun_01abc124" \
  -H "x-api-key: $ANTHROPIC_API_KEY" \
  -H "anthropic-version: 2026-10-21" \
  -H "anthropic-beta: managed-agents-2026-04-01"
```